**Folder grants that the app always refuses**

Granting a folder to a conversation works for tasks and Code sessions in Claude Desktop on third-party (3P), but one conversation type never receives a grant. The app turns the request down even if it is made through internal interfaces, and Claude isn't given the tool that would request folder access. That conversation type is Chat. Its access to user folders is limited to reading the folders added to a project, for conversations inside that project.